Two or more people can change one slide deck simultaneously in Claude, with no need to take turns. To see which slide a teammate is working on, look at the slide thumbnails, which indicate who is on each one. This simultaneous work in Claude Slides is open to teammates who have been given edit access to the deck through Share.